A restaurant's card reader fails at noon, the owner files a ticket with the point-of-sale vendor, and the hardware team first sees it at four. The vendor's developer confirms that Claude labeled the ticket correctly. The lost hours came from the job that collects new tickets, which runs twice a day.

In a pull-based Claude ticket routing integration, your code pulls the latest tickets on a schedule, and routing happens at pull time. A ticket filed just after one pull stays unrouted until the next, so a pull frequency that is too low might make routing overly slow.

Pulling more often shortens the wait, although a frequency that is too high might produce unnecessary calls to the support ticket system. The developer could also consider push-based integration, where the ticket system sends a webhook event to a public endpoint, provided the system's APIs offer that.